Before deleting her hand-written loop that catches a refusal and calls a second model, the lead engineer of a crossword-clue generator wants to know whether her deployment qualifies for something built in.

Server-side fallback does that job: the API retries a refused request on another model and returns one response. It is a beta, enabled with the header `server-side-fallback-2026-07-01`, and two platforms offer it: the Claude API and Claude Models on Google Cloud (Anthropic managed).

Ten models support it:

- Opus: `claude-opus-5`, `claude-opus-5-5`, `claude-opus-5-6`
- Sonnet: `claude-sonnet-5-5`, `claude-sonnet-5-6`
- Fable: `claude-fable-5`, `claude-fable-5-1`, `claude-fable-5-2`
- Mythos: `claude-mythos-5-1`, `claude-mythos-5-2`

Her generator calls `claude-sonnet-5-6` through the Claude API, so both the model and the platform are on the supported lists, and she can add the `fallbacks` field with the beta header.